A newly appointed administrator tried to let developers skip approval prompts again by changing a word in the configuration to "allow". Every developer stayed locked out of that mode. A typo elsewhere had the opposite result, and a model he meant to forbid remained available.

Both come from how Claude Code reads bad values in the JSON on the Enterprise Admin Console's **Claude Code** page. When a switch or a group has a value that Claude Code can't read, it applies the strictest value for most of them. Writing `"disableBypassPermissionsMode": "allow"` in `permissions` keeps bypass permissions mode blocked for every developer until the value is corrected. The value that Claude Code expects for that key is `"disable"`.

Deny settings fail in the other direction. One that isn't a list, such as `"deniedModels": 5`, denies nothing, so he has to rewrite it as a list of models.